**What are all the `[review]` tags in my policy-starter draft?**

They mark decisions left for the reviewing attorney. The policy-starter skill in Anthropic's ai-governance-legal plugin tells Claude to put a `[review]` flag on every choice point and every judgment call in the draft AI usage policy. It spells out what counts: every threshold, every named tool, every disclosure trigger and every enforcement consequence is a `[review]` line.

The tag also appears at the bottom of each drafted section, where Claude is told to add `[review]` open questions. The skill's reason is that the output is a draft which the attorney reviews and adopts.